**Will the Claude API reject requests if a customer loses ZDR approval?**

*Question:* I check each customer's zero data retention approval once, at onboarding. I figure that if anything changed, calls through the ZDR workspace would start failing and we'd notice.

*Answer:* They wouldn't fail. Anthropic can withdraw an end customer's approval for zero data retention (ZDR), and a request sent through the wrong workspace comes back without an error. Check every status on a schedule by retrieving each user profile by ID. In the Python SDK:

```python
client = anthropic.Anthropic()

profile = client.user_profiles.retrieve(profile_id)

print(profile.programs)
```

Read the data retention exemption status in the result. When it's no longer `active`, move that end customer's requests back to your workspace with 30-day retention.